**I'm new to Claude in Chrome. Can it do something on a website on a regular basis without me starting it each time?**

It can, through scheduled tasks. The Claude in Chrome extension runs recurring browser tasks automatically on a schedule you choose: daily, weekly, monthly, or annually. You set the task once and Claude handles it from there, such as checking something on a website at a set time every day.

Scheduling works with shortcuts, which are prompts you have saved for reuse. To make a shortcut run automatically, click the clock icon in the upper right corner of the extension panel. Claude in Chrome is available on paid plans (Pro, Max, Ultra, Team, and Enterprise).